**Q: One of my peer companies shows an EBITDA margin higher than its gross margin. Would Anthropic's comps-analysis skill let that pass?**

No, that row fails one of its sanity checks. The comps-analysis skill in Anthropic's financial-services repository, which guides Claude in building comparable company analyses, includes a margin test:

```
Gross margin > EBITDA margin > Net margin
```

Gross margin should be the highest of the three, EBITDA margin (earnings before interest, taxes, depreciation and amortization as a share of revenue) should sit in the middle, and net margin should be the lowest. The skill describes this ordering as "always true by definition", so an EBITDA margin above gross margin breaks the test.